To carry Claude Mythos 5.2's reasoning forward in a Messages API conversation, return it each turn exactly as received, even when a block is empty. Resuming a saved conversation adds a condition about accounts: use the originating account or a linked one, because the API discards reasoning that came from any other account. Both practices concern the same content, the model's `thinking` blocks.